**Prototype's first week, and the prompt is still rough. Quality work or speed work first?**

Quality first. When building on the Claude API, it's always better to begin by engineering a prompt that works well without constraints on the model or on the prompt. Latency reduction comes afterward.

The risk in reversing the order is that you might never discover what top performance looks like. If you restrict the model and squeeze the prompt from the start, the best achievable output may stay hidden from you.

Once the prompt performs well, move on to the speed techniques: choose a faster model such as Claude Haiku 5.5, reduce prompt and output tokens, and stream responses so that users see output before it is complete.